During code review on a fitness app's workout-planning agent, a teammate flags a helper function that attaches a beta header to every call. The project began as hand-written HTTP requests and has since moved to the SDK, and nobody is sure whether the helper can go.

For calls that go through the SDK, it can. Claude Managed Agents is in beta and needs a beta header on each request to its endpoints, but the SDK sets that header for you. The `ant` CLI does the same for commands run from a terminal. Only requests built as raw HTTP need it added by hand:

```http
anthropic-beta: managed-agents-2026-04-01
```

If any raw calls remain in the project, they keep this line, unless the documentation page for the feature being called gives other header instructions, in which case that page applies.